A new development director at a regional theater inherits years of old funding applications scattered across shared folders, some funded and some rejected. He is unsure whether they are worth digging out.

They are, according to the grant-rfp-writer skill in Anthropic's Small Business plugin. It treats past applications and proposals, won and lost, as the single most valuable input to every future draft. They supply reusable pieces such as program descriptions and staff bios, and the debriefs from losses show what to rebuild.

The skill tells Claude to gather them from Drive, M365 or uploads, under a condition. The store must be confirmed as the organization's, and it is searched by the organization's name, following the plugin's `shared/tenant-scope.md` file. For the director, that means the theater's own confirmed store, searched under the theater's name, with rejected applications collected alongside funded ones.